The only IT administrator at a 60-person publisher tracks Claude users in a spreadsheet, adds new hires by hand and fields questions about who is paying for what. He wants access and billing handled in one place, with different privileges for different people.

The Claude Team plan provides this, and Standard seats are enough. Its admin tools and billing management centralize access and billing. It also includes advanced identity and access management. Single Sign-On (SSO) and Domain Capture enhance authentication security and the user experience. Just-in-Time (JIT) provisioning streamlines user authentication and helps manage access across the organization. Role-based permissioning lets him customize access levels and control user privileges.

None of these tools requires Premium seats, which carry the same features and differ by offering significantly more usage.